# Design note: a job that keeps an eligibility list file from the Claude API

**Scope.** The job wraps the Claude API's Download Eligibility List endpoint, `GET /v1/user_profiles/eligibility_lists/{eligibility_list_id}/content`. Each call yields the file of a single version of an eligibility list. The endpoint is in beta and needs `platform-efs-attestation-2026-11-05` in the `anthropic-beta` header.

**Precondition.** Anthropic must have approved the platform for this endpoint. Platforms without that approval cannot call it, so the job is deployed only where the approval exists.

**Branching on failures.** The job reads `error.details.error_code` from the response body, since that field holds the endpoint's specific codes. It keeps a default branch as well, because the general HTTP errors that apply to every method can also come back.

**Retired files.** A stored version ID cannot be treated as permanent. When a version's file has been retired, the endpoint answers HTTP 404 with `eligibility_list_file_retired`. The job then lists the versions afresh and downloads the newest, instead of repeating the request with the old ID.

**Status 503.** The endpoint can respond with `authorization_check_unavailable` under HTTP status 503. The job records this code in its own branch, apart from the 404 cases, so that it is never reported as a retired file.

**Accepting a download.** A successful response is followed by an integrity check. The job accepts the copy only when its length equals the version's `file.size_bytes` and its SHA-256 equals `file.sha256`. A difference in either value sends the job back to download the file once more.